**Return values compared: three Python helpers for Claude's text editor tool**

An application that offers Claude the text editor tool (`str_replace_based_edit_tool`; type `text_editor_20250728` for Claude 4 and later models) performs the file operations itself. These sample helpers back up a file, replace text in it and check it afterwards.

```python
def backup_file(file_path, backup_dir):
    backup_name = f"{uuid.uuid4()}-{os.path.basename(file_path)}"
    if os.path.exists(file_path):
        return shutil.copy(file_path, os.path.join(backup_dir, backup_name))
    return None

def safe_replace(file_path, old_text, new_text):
    with open(file_path, "r", encoding="utf-8") as f:
        content = f.read()
    count = content.count(old_text)
    if count == 0:
        return "Error: No match found"
    elif count > 1:
        return f"Error: Found {count} matches"
    else:
        new_content = content.replace(old_text, new_text)
        with open(file_path, "w", encoding="utf-8", errors="replace") as f:
            f.write(new_content)
        return "Successfully replaced text"

def verify_changes(file_path):
    try:
        if file_path.endswith(".py"):
            with open(file_path, "rb") as f:
                ast.parse(f.read(), file_path)
            return "Syntax check passed"
        return "No checks defined for this file type"
    except (OSError, SyntaxError, ValueError) as e:
        return f"Verification failed: {e}"
```

`backup_file` is the only one that can give back `None`, which happens when the path does not exist. Otherwise it hands over whatever `shutil.copy` returns, after naming the copy with a UUID in front of the base name. Choose a `backup_dir` outside the directories that Claude can edit.

`safe_replace` reports through three strings, selected by how often `old_text` occurs. Zero occurrences and more than one both produce text that begins with "Error:", and the file is rewritten only when the count is exactly one. Reading and writing both use UTF-8, and the write adds `errors="replace"`.

`verify_changes` has three strings as well. A `.py` file, opened in binary mode, passes when `ast.parse` accepts it. Other paths get "No checks defined for this file type". An `OSError`, `SyntaxError` or `ValueError` becomes a "Verification failed" message that includes the exception.